**Q: Raw formats from the Zoom Linux Meeting SDK?**

Video comes as YUV420 and audio comes as PCM at 32kHz. Those are the formats that the Zoom plugin's `meeting-sdk/linux` skill, in the anthropics/knowledge-work-plugins repository, lists under raw data access for the Zoom Meeting SDK for Linux. They differ from the output of Zoom's cloud recording, which yields Zoom-managed MP4, M4A and transcript assets after the meeting. The skill recommends the raw route when a bot has to own the PCM/YUV media or send it directly into an AI pipeline, and notes that with this SDK `StartRawRecording()` is required for recording control.